`web_fetch` is the Claude API tool that pulls the complete content of a page, which allows Claude to cite specific passages. It pairs with web search when the answer lives in long-form content, such as documentation pages, articles or specifications, that a search snippet can't fully capture. The `tools` array for the pair is:

```json
{
  "tools": [
    { "type": "web_search_20260209", "name": "web_search" },
    { "type": "web_fetch_20260209", "name": "web_fetch" }
  ]
}
```